**Relabeled since, but what did it say back then?**

A coffee roaster's pricing workbook now reads "General" on the shared drive, yet a manager remembers it as "Confidential" on the day a buyer uploaded it to a claude.ai chat. The developer asked to settle this can't learn it from today's copy.

The Compliance API on Claude Platform records the earlier state. Its `purview_sensitivity_labels` field reports the Microsoft Purview Information Protection sensitivity labels (MIP labels, the classifications such as Confidential) that a file had at upload. For a chat file, call Get file metadata with a Compliance Access Key that has `read:compliance_user_data` and read that field.

Coverage is Word, Excel, PowerPoint, and PDF files that members upload to a chat or project. The feature is in beta for Claude Enterprise. Some organizations don't get labels, including those with zero data retention or on a HIPAA-ready Enterprise plan.